**Is there any guidance on telling Claude that a task is time-sensitive?**

*I searched the prompting pages first. I'd love to show the model a running clock too, if that's a thing.*

It is, and you'll find it on the Claude Platform cost optimization page:

```
https://platform.claude.com/docs/en/about-claude/models/optimizing-for-cost-and-intelligence.md
```

That page explains how to tell the model that time matters and how to show it the elapsed time. The rest of it deals with spending: measured cost levers, savings from caching and batching, cost-per-task comparisons across effort settings and models, budget controls, and guidance on using multiple models. It's also the page to open when deciding between a different model and a different effort level on cost grounds.